The clinical-trial-protocol-skill, in the anthropics/life-sciences GitHub repository, tracks progress in two ways while generating a clinical trial protocol. It tells Claude to update `waypoints/intervention_metadata.json` after each step. It also has Claude show progress indicators to the user, with "Progress: 3/6 steps complete" and "Progress: 2/2 research steps complete" given as examples, and provide clear feedback on what is happening.